**Supplying the key when listing Code Artifacts**

A request that lists Artifacts through Anthropic's Compliance API has to carry a Compliance API key. In the example call to List Code Artifacts (`GET /v1/compliance/apps/code/artifacts`), that key is kept in an environment variable named `ANTHROPIC_COMPLIANCE_API_KEY` and travels as a bearer token. In curl, the argument that does this is:

```bash
-H "Authorization: Bearer $ANTHROPIC_COMPLIANCE_API_KEY"
```

The shell substitutes the variable's value inside the double quotes, so the server receives the key in the `Authorization` header after the `Bearer` keyword.